**Letting an orchestrator model write the sub-agent prompt**

Sub-agent instructions can be generated from the user's question by another model. In the Claude Cookbook's Haiku sub-agent recipe, Claude Opus 5.5 takes the orchestrator role: given a question about how Apple's net sales changed during the 2023 financial year, it writes the prompt that the Claude Haiku 5.5 extraction sub-agents receive. The Python code makes this request with `client.messages.create(model="claude-opus-5-5", max_tokens=2048, messages=messages)`, wrapped in a function called `generate_haiku_prompt`:

```python
haiku_prompt = generate_haiku_prompt(QUESTION)
print(haiku_prompt)
```